The Candid connector for Claude includes a capability called "Find mentioned organizations." It automatically identifies the names of organizations that appear in a conversation and links them to their official Candid profiles. Candid's database covers 1.9M+ nonprofits and foundations. The connector is currently in beta with core functionality available, and paid Claude plan users can enable it.